A sales manager preparing proposals for the end of the quarter has been using Claude heavily and wants to know two things: will he be warned as his spending nears the limit, and how does he ask for more? Claude Enterprise handles both inside the app.

Users receive in-app notifications at two thresholds, 75% and 95%. These differ from the alerts sent to admins, which come at 75% and 90% of an org-level spend limit. When he needs more room, he can request a limit increase directly from his admin without leaving Claude. Anthropic announced spend alerts for Claude Enterprise on July 2, 2026. In practice, he can send the request when the 75% notice appears instead of waiting for the one at 95%.